Reading through the sign-in flow of the Claude apps gateway, a security analyst named Farid notices that developers submit a code on a web page. He asks what prevents someone from trying codes over and over until one matches a colleague's pending sign-in.

The protection is the `device_verify` limit in the `rate_limits` block of `gateway.yaml`. It is a per-IP rate limit on `user_code` submissions at `/device`, and it is what stops a person from guessing another developer's code. These are the defaults, 10 submissions per 600 seconds:

```yaml
rate_limits:
  device_verify:
    max: 10
    window_seconds: 600
```

The block is optional, so the limit holds even when Farid's file never mentions it. A large rollout may need a higher `max`, but since this number is the defense against guessing, he should raise it only as far as the rollout requires.